Delete a Telemetry Destination, a beta organization endpoint of the Claude API, is reached on Google Cloud (Anthropic managed) through `claude.googleapis.com`. The URL includes the Google Cloud project and the segment `locations/global/claudeOrganization/invoke` ahead of the usual path, and the bearer token is an access token printed by gcloud. Deleting the destination is permanent.

```bash
curl https://claude.googleapis.com/v1/projects/$ANTHROPIC_GOOGLE_CLOUD_PROJECT/locations/global/claudeOrganization/invoke/v1/organizations/telemetry_destinations/$DESTINATION_ID \
    -X DELETE \
    -H 'anthropic-version: 2026-10-21' \
    -H "Authorization: Bearer $(gcloud auth application-default print-access-token)"
```